The Compliance API gained coverage of Cowork sessions started on claude.ai web or mobile, according to an Anthropic changelog entry dated August 3, 2026. Claude Enterprise organizations can use it to retrieve the transcripts of those sessions, and the capability was released in beta. Anthropic presented the change as a way for compliance teams to include web- and mobile-started Cowork sessions in their audit process.